**`timeout_seconds`: the input of a wait call**

`timeout_seconds` is an optional input of the `wait` tool, which is part of async tools on the Claude Messages API. Claude sets it to limit that single wait. The API takes no action on the value. The input arrives in a normal `tool_use` block, in a response whose `stop_reason` is `tool_use`, the same way as a call to any tool that your application runs:

```json
{ "type": "tool_use", "id": "toolu_02", "name": "wait", "input": { "timeout_seconds": 120 } }
```